Claude Duet runs on your Claude account and uses the connectors, or links to apps, that you've set up in Claude, but the research preview has gaps. It can't see all of your projects yet. Some connectors work with limits in Claude Duet, and others aren't available there yet. The help center's list of limitations says which connectors are affected.